# Troubleshooting: a gateway alias behaves differently after a Claude Code upgrade

**Symptom.** Developers use Claude Code through the organization's LLM gateway, which forwards requests to the model provider and exposes a model under a name of its own, such as `prod-opus`. After moving to a newer Claude Code release, they notice that sessions on this alias are handled differently. No error appears, and the gateway's configuration is the same as before.

**Cause.** An unchanged gateway does not guarantee unchanged behavior, since some of what Claude Code does is determined by the installed version. Model recognition is one such thing. When the installed version meets a model ID it doesn't know, and a gateway alias like `prod-opus` is such an ID, it falls back to default assumptions in three places:

- adaptive reasoning
- the effort parameter
- the context window

The ID stays on those defaults until a later Claude Code version recognizes it or an administrator maps it.

**Fix.** Either of two changes keeps the capability assumptions constant across upgrades:

1. Route Anthropic model IDs at the gateway. Claude Code sends a model name such as `claude-sonnet-4-6` in each request, and the gateway maps that name to an upstream model, in most gateway products through a model list or routing table.
2. Keep the alias and add a `modelOverrides` entry. The entry maps the Anthropic model ID to your alias.

**On a cloud provider connection.** A third route is available there: declare the capabilities of a pinned model. This can be done instead of routing Anthropic IDs or adding a `modelOverrides` entry.